An early finish to a siege run has a precondition: an audited chain must be in the ledger of proved, refuted and open claims, and the bookkeeping script makes that determination. The restriction lifts at round 4 by default, after which the judge can conclude without it. The threshold is the MIN_ROUNDS setting of `/math-proof:siege`, a skill in Claude Code's math-proof plugin.